**If Claude Desktop reports a healthy sandbox on an SSH host, has it verified that the folders and network hosts match my policy exactly?**

No. The status is Claude Code's own report from the remote host, and Claude Desktop compares only part of it with your policy. Folders aren't compared at all: the folders that the sandbox allows aren't checked against the ones in your policy. Network hosts get a one-way check. If the report lists the allowed network hosts and one from your policy is missing, Claude Desktop 3.6556.1 or later reports `overridden`. Extra network hosts that the remote host's own settings add aren't checked for, so a good status doesn't rule them out.